`client.Beta.Agents.New` in the Anthropic Go SDK creates an agent in Claude Managed Agents, and that agent is a persistent object. An agent holds the model, system prompt and tools, and it keeps existing after the call returns. The application creates it once, saves the ID from the result (`agent.ID`), and supplies that ID each time it starts a session with `client.Beta.Sessions.New`. A session refers to the stored agent by ID, so many sessions can share one agent.

```go
Agent: anthropic.BetaSessionNewParamsAgentUnion{OfString: anthropic.String(agent.ID)}
```